# Decision guide: which Compliance API activity answers a question about a project tag key?

A tag key labels Claude projects, and a cost code is one example. The Compliance API feed at `GET /v1/compliance/activities` reports the creation of a key and later changes to it as separate activity types.

## Creation or change?

To learn that a key came into existence, look for `claude_project_tag_key_created`. Its `claude_project_tag_key_id` is the key's tagged ID, in a form like `"tkey_01Ab..."`. To learn how an existing key changed, look for `claude_project_tag_key_updated` and read its `action` field.

## Which action?

| Question | `action` value |
|---|---|
| Did the key stop accepting a new value on a project? | `archived` |
| Did an archived key become active again? | `unarchived` |
| Did the setting for asking for a value on new projects change? | `prompt_on_new_projects_updated` |
| Did the setting for allowing the key on chats and sessions change? | `allow_on_chats_and_sessions_updated` |
| Did the setting for requiring the key on chats and sessions change? | `require_on_chats_and_sessions_updated` |
| Was the key switched between accepting any value and accepting only values from its list? | `allowed_values_changed` |

The seventh possible value is `unspecified`, so code that branches on `action` needs a case for it.

## Distinctions to keep in mind

Archiving leaves existing values in place. An archived key can no longer be given a new value on a project, and projects keep the value they have.

Allowing and requiring are separate settings for chats and sessions, and each has its own action.

The action `allowed_values_changed` reports a switch between the two acceptance modes. Values being added to, put back on or archived from the list are recorded under another type, `claude_project_tag_key_values_updated`.